Version v2.1.311 and version v2.1.323 are the two thresholds to check if you sign in to Claude Code through a Claude subscription or use an Anthropic API key and want to change effort by keyboard. From v2.1.311, in a session that fetches feature flags, the effort shortcuts `Shift+Up` (raise) and `Shift+Down` (lower) work. Using `Ctrl+X =` to raise or `Ctrl+X -` to lower requires v2.1.323 or newer. Cloud providers have different requirements.